**Auditing old code that reads sales opportunities**

During a code review, Lucía finds that her company's pipeline dashboard calls Zoom addresses beginning with `/iq/deals`. She wonders whether these are still the right ones and how many she may have to change.

They are marked Deprecated. The Deals tag of the Zoom Revenue Accelerator API has 8 operations: four current ones under `/zra/deals` and four matching deprecated ones under `/iq/deals`. The deprecated set is:

```
GET    /iq/deals                      listDealsDeprecated
GET    /iq/deals/{dealId}             getDealInfoDeprecated
DELETE /iq/deals/{dealId}/activities  DeleteActivityFromTheDealDeprecated
GET    /iq/deals/{dealId}/activities  getDealActivitiesDeprecated
```

Each has a current counterpart with the same method and the same path after the prefix, so `GET /iq/deals` corresponds to `GET /zra/deals`. Both sets are listed in the Revenue Accelerator reference of the Zoom plugin in `anthropics/knowledge-work-plugins`.